A bug report comes in for a bird-survey data cleaning tool: "The expert model returns nothing useful." The developer attached the message content that his client received when the agent asked for guidance:

```json
[{"type": "redacted"}]
```

Nothing is broken. The agent runs on Claude Managed Agents (beta) and uses Claude Opus 5.6 (`claude-opus-5-6`) as its advisor, the model that the primary thread consults mid-turn. Claude Opus 5.6 is the default advisor choice, and it is a redacted advisor. With a redacted advisor, the agent reads the full advice server-side, while the client gets only the placeholder above as the content of the `agent.thread_message_received` event.

The client code should accept that placeholder as normal content and not log it as an empty reply. It should not echo the block back either, because an event from a client that contains a `redacted` block is rejected with a 400.